When an Express server should receive Zoom's RTMS webhooks and print live transcripts, it needs JSON body parsing and a POST route that reacts only to `meeting.rtms_started`, `webinar.rtms_started` and `session.rtms_started`. For each of those events it builds `new rtms.Client()`, attaches a transcript callback and calls `client.join(payload)`. The RTMS SDK quickstart in the partner-built Zoom plugin (anthropics/knowledge-work-plugins) wraps that logic in `rtms.createWebhookHandler` from `@zoom/rtms`.

```javascript
import rtms from "@zoom/rtms";
import express from "express";

const app = express();
app.use(express.json());
const RTMS_EVENTS = ["meeting.rtms_started", "webinar.rtms_started", "session.rtms_started"];

app.post('/webhook', rtms.createWebhookHandler(({ event, payload }) => {
  if (!RTMS_EVENTS.includes(event)) return;
  const client = new rtms.Client();
  client.onTranscriptData((data, timestamp, metadata) => {
    console.log(`${metadata.userName}: ${data.toString('utf8')}`);
  });
  client.join(payload);
}, '/webhook'));

app.listen(3000);
```